**Scanned PDFs and images with citations enabled**

Scanned PDFs that contain no text, along with images, are inputs that Claude can answer questions about but can't cite. This holds in the Claude API even when the document block has `"citations": {"enabled": True}` (Python syntax), because citations quote only text. An app that sends a scanned warranty still receives answers about the warranty. Those answers come without quotes, so readers have nothing attached to check Claude's words against.